**Q: We're thinking about hiring in a country where we've never had staff. Does the Employment Legal plugin for Claude help at the very beginning of that planning?**

It does, through a skill named expansion-kickoff. This part of the Employment Legal plugin starts international expansion planning for a new country. The skill gathers intake and runs EOR vs. entity framing, where EOR stands for employer of record and is set against having an entity of your own. It also drafts cross-functional questions and surfaces flags specific to the country in question. Once the project is under way, status updates belong to a different skill in the same plugin, expansion-update.